**153, 236 and 581 tokens per second**

Three Claude models were timed on the Claude API under the same settings: medium effort, adaptive thinking and standard speed rather than fast mode. Opus 5.5 wrote 153 output tokens each second and Sonnet 5.5 wrote 236. The top rate, 581 per second, belonged to Haiku 5.5, making it the quickest token generator of the three. The Claude Cookbook published these numbers on November 2, 2026, and results can differ between runs as service conditions change.